# Decision guide: which release of `Anthropic.Foundry` introduced what you need

A C# team that uses the Foundry package of the Anthropic C# SDK (`Anthropic.Foundry`) can judge whether an upgrade is due by matching its need to the release that first added it.

| Need | Added in | Release date |
|---|---|---|
| `WithRawResponse` on the Foundry client | 0.4.0 | 2026-01-14 |
| The models `claude-mythos-5` and `claude-fable-5` | 0.7.0 | 2026-06-09 |
| Server-side fallbacks on refusal | 0.7.0 | 2026-06-09 |
| Client-side fallbacks middleware | 0.7.0 | 2026-06-09 |
| Native OpenTelemetry tracing in the client | 0.8.0 | 2026-10-14 |
| API version 2026-10-21 | 1.0.0 | 2026-10-21 |

**If the application calls `claude-mythos-5` or `claude-fable-5`,** 0.7.0 is the release that brought support for both, together with server-side fallbacks on refusal.

**If the API provider has no server-side fallbacks,** look at the other feature from 0.7.0. That release shipped a middleware that handles fallbacks on the client side, intended for providers lacking the server-side kind.

**If the team wants traces of SDK activity,** the relevant release is 0.8.0, which built OpenTelemetry tracing into the client natively.

**If the code only depends on `WithRawResponse`,** that support dates back to 0.4.0.

**If the application must use API version 2026-10-21,** it needs the support added in 1.0.0. This row carries a warning that the others do not: the 1.0.0 release flagged support for the new API version as a breaking change, so that upgrade deserves its own review and testing.